**How can I tell that setup really made a new CA for our MCP tunnel and didn't keep the old one?**

Compare fingerprints. Replacing a setup-created certificate authority (CA) on a Claude Enterprise MCP tunnel begins with recording the old CA's fingerprint, so print it again now and set the two side by side.

An identical value means no replacement happened. Revoke nothing, recheck the procedure's conditions (on Helm, for example, `setup.skip` must not be `true`), and resume from the step that deletes the stored CA.

A different value means you have a new CA, but hold off on testing. On Helm, wait for the last old pod to disappear. On Docker Compose, wait until every added host holds the new server certificate. After that, test the tunnel with a tool call.